Falling back to another model from inside the Go process, after Claude Fable 5.2 (`claude-fable-5-2`) refuses on policy grounds, requires a middleware plus state kept per conversation. Both come from `lib/betafallback` in the Claude Go SDK. The state is supplied with `betafallback.WithBetaFallbackState(&betafallback.BetaFallbackState{})`, and the middleware is registered as shown here.

```go
client := anthropic.NewClient(
    option.WithMiddleware(betafallback.BetaRefusalFallbackMiddleware(...)),
    // a bedrock.With... or vertex.With... option follows here
)
```

For clients with a `bedrock.With...` or `vertex.With...` option, that order is required. The middleware is silently inactive when it comes later or is attached to one call.